**Completion in the Model Context Protocol**

Completion is a utility of the Model Context Protocol (MCP), described in the 2026-07-28 specification. It gives MCP servers a standardized way to offer autocompletion suggestions for arguments. Two kinds of target have arguments that can be completed: prompts, which are identified by name, and resource templates, which are identified by URI. While a user fills in an argument value for one of these, the server can supply contextual suggestions for that value.